A French platform for forming and managing companies stands behind one of the plugins on the Claude marketplace at claude.com. That platform is Contract-Factory, and it supplies both the plugin and the data the plugin offers, which is official information on French companies drawn from the Registre National des Entreprises (RNE). The plugin carries the provider's name in its title: Contract-Factory — Sociétés & SIREN.